The office manager at a fire-protection contractor asks whether Claude can already see the work orders in the software her technicians use. In Anthropic's Small Business plugin, the build-connector skill answers this first with `ToolSearch`, which checks whether Claude can already reach the tool. Claude passes the exact product name as the query. For a product called ServiceTrade, the call looks like this:

```
ToolSearch({query: "ServiceTrade", max_results: 5})
```

If that returns nothing relevant, the skill has Claude retry once, using the vendor's category instead of the brand name. For this manager's software the second query would be `"field service management"`. This search for Claude native connectors is the primary step of the skill's discovery process, and it comes before any search of the MCP Registry or Zapier.